A music-royalty calculator has Claude run code over record labels' sales files. Application logs show a customer ID on every request, but Anthropic's usage figures still list some usage under no customer.

The IDs are user profile IDs, and the figures come from the Usage and Cost Analytics API, which is in beta. On the Claude API and Claude Models on Google Cloud (Anthropic managed), calling its usage endpoint with `group_by[]=user_profile_id` gives a row per user profile with usage, plus a row whose `user_profile_id` is `null`. That `null` row holds more than unattributed requests: it also counts usage that isn't a request, such as code execution container time.

To separate the two, also group by `product` and ignore rows whose `product` is `null`. Then compare the remaining `null`-profile `requests` with the total.